An operations manager has inherited her company's Vanta account along with a to-do list: write up policies, link them to controls, give tests an owner, and attach files where evidence has been requested. She asks whether a plugin has tools for these jobs.

Seven tools in the Claude marketplace listing for the Vanta connector plugin match her list by name. For policies there are `createPolicies` and `checkRemainingPolicyDrafts`. Controls have `createControls`, and `createPolicyControlMappings` names the mapping between policies and controls. Test ownership appears as `assignTestOwnership`. Evidence and documents are covered by `addDocumentsToEvidenceRequest` and `createCustomDocuments`.

The plugin reads from and manages a trust management program within Vanta. Which of these tools she actually has depends on the connected organization's enabled features and on her user permissions.